A curious contractor writes a script that sends requests straight to the company gateway with a model name his role isn't given, hoping the restriction lives only in the Claude Code menu. He gets a `400` back.

The Claude apps gateway enforces a policy's `availableModels` list on the server at `/v1/messages`, in addition to serving it to clients. A denied model returns `400` no matter what the client sends.

Admins should note two consequences. An empty `availableModels` list denies every model, so it locks the matched users out entirely. The check also applies to the model a session starts on, before the developer has picked anything. If a policy allows only `claude-sonnet-4-6`, for instance, its sessions must start on that model, since any other starting model is rejected.